Anthropic's pitch-deck skill, in the Pitch Agent plugin of the financial-services GitHub repository, covers the case where Claude's own calculations do not match the projections in the source material for a deck. Claude is told to show its calculation methodology and to note the discrepancy along with possible causes, such as a different base year or a different methodology. If the difference is material, both values are presented. The issue is then flagged to the user for resolution.